For a multi-agent pull request review at a chosen effort level, Claude Code 2.1.202 (July 6, 2026) pointed to `/code-review <level> <pr#>`. For a fast single-pass review, that release restored another command to its earlier form. Since 2.1.186 (June 22, 2026), that command had been sharing its review engine with `/code-review medium`. The command in question is `/review <pr>`.